**We have two Claude projects planned: a live support chat and descriptions for our whole product catalog. Would batching help with either?**

It helps with the catalog, not the chat. Claude's Message Batches API processes large volumes of Messages API requests asynchronously, so it suits bulk work where immediate responses aren't required and cost efficiency matters. Product descriptions are a typical case of bulk content generation, as are article summaries. A live chat needs its reply right away, which rules it out. Other good candidates are large-scale evaluations with thousands of test cases, moderation of user-generated content, and data analysis that produces insights or summaries for large datasets. For work of this kind, batching reduces costs by 50 percent.